A user of Claude Desktop on 3P whose most recent choice on a computer was `Acme` for a `client` label finds `Acme` already set on the next chat, session, or scheduled task started there. Work started through Quick Entry gets those last-chosen values as well, without showing them to the user. This carry-over is how usage tags behave, the beta cost-tracking feature that supports chats, sessions, and scheduled tasks from Claude Desktop 19.28495.1.